Removing the custom connector is the last thing you do, after allowing access has brought you back to Claude with it connected. Before that point, the test Claude account should have seen Claude's approval page, any sign-up steps of yours, and your permission screen, in that order, with your privacy policy and terms presented ahead of account creation. Together these results mean that your test server passes the check for connector sign-up with Claude, which is in beta.